**What do I attach to a bug report for a resumed turn?**

*No error code, no exception. The output after resuming is just not what I expected. Should I paste the resumption token into a ticket?*

Send the request ID. When Resumable Messages, the Claude API beta for resuming an unfinished turn (beta header `resumption-2026-10-08`), returns an unexpected response, you report it by giving support the request ID of that response. A turn can span more than one request, so pick the ID that belongs to the response that looked wrong.

If you had received a 400 `invalid_request_error` instead, you would read `error.details.error_code` first, because codes such as `resumption_token_invalid` and `resumption_request_changed` have known causes and fixes.